**Q: Okay, I've got Anthropic's Small Business plugin installed and I'm staring at an empty chat. What do I do first, and how long will it take?**

A: Say "get me started." That phrase begins a setup that takes 15 minutes, according to the plugin's README. The setup does four things. It connects your first two tools, it proves value with one real run, it learns your business, and it captures your brand so that every report comes out in your colors. From then on, you just describe what you need and Claude picks the skill.